Priya is building an internal tool that asks Claude, through Amazon Bedrock, to turn plain-English requests into JSON configuration snippets. She tests prompt changes by pasting outputs into an editor one at a time to see whether they are well formed. With dozens of test cases, she has started skipping the check.

Code-based grading replaces that manual step. In a prompt evaluation, where a prompt is run against a dataset of test cases and each output is scored, a code grader is a piece of ordinary code that checks two things: whether the output follows the correct format and whether its syntax is valid. It is an extra layer of validation on top of the rest of the evaluation. It is especially useful when Claude is asked to generate code, JSON, or regular expressions, which is exactly what Priya's tool produces.